**Q: Why aren't total debt and cash just extra rows in the three-year table of the S&P Global equity research tear sheet?**

A: The capital structure figures cover only the most recent fiscal year, and the S&P Global tear-sheet skill (in anthropics/financial-services) says not to append them to the 3-year Financial Summary because blank cells in the prior-year columns look like missing data. They go in a separate two-column sub-table (Metric | Value) directly below, with no extra spacing between the two tables:

| Metric | FY[latest] |
|---|---|
| Total Debt | $XXM |
| Cash & Equivalents | $XXM |
| Net Debt | $XXM |

This layout matches the capital structure format used in the skill's Corp Dev and IB/M&A tear sheets.